# Questions about reading a shared artifact in a Claude Code cloud session

*What is being read?*
An artifact is a live, interactive page published from a Claude Code session to claude.ai. The feature is available on Pro, Max, Ultra, Team, and Enterprise plans.

*How do I get Claude to read one that a teammate shared with me?*
Paste its URL into your prompt, or attach it from the `/artifacts` list. Claude Code can save the full source of the page to a local file, and Claude can open that file.

*Why was I asked to approve the read?*
One reason is the network setting. In a cloud session without network access, Claude Code can ask before the Artifact tool reads an artifact. For a cloud environment, that setting is the **None** level. The request comes in addition to any prompt from your permission mode or rules.

*Can auto mode handle that approval?*
In auto mode, the classifier can approve instead of you. Cowork is the exception: in a Cowork session, the approval is yours alone.

*I approved a read earlier. Why am I being asked again?*
When Claude Code can't confirm a cloud session's network setting, or can't confirm who made the artifact, it asks, and your approval covers only that one request.

*What does auto mode do when the owner or network setting is unconfirmed?*
The classifier can decide without asking you, and it can either approve the read or block it.